When colleagues need to reach a self-hosted Claude Managed Agents server's web console at a shared hostname, plain HTTP is not enough. Unencrypted sign-in functions at just two addresses, `127.0.0.1` and `localhost`. Anywhere else calls for HTTPS, and the component that supplies it is a TLS-terminating proxy, which an administrator places in front of port 8400.